**Three AWS routes, two Google routes, one Microsoft route**

An application that needs Claude's reply to match a JSON schema has several places to run. On AWS it can use Amazon Bedrock, Amazon Bedrock (bedrock-runtime) or Claude Platform on AWS. On Google Cloud, Claude Models are covered in both the Anthropic managed and the Google managed form. Microsoft Foundry and the Claude API complete the set. The feature that provides such replies is structured outputs, and its status is stable on every one of them.